**Practice exercises: what to run once a Claude app eval exists**

In each scenario, `/claude-api build-eval` has already produced an eval for a Claude-powered app (inputs, runner, grader) and a baseline score, the app's result before any change. Name the command to run, then check the answers.

**Scenarios**

1. A translation app scores lower than the team wants, and the eval was built in order to hill-climb, that is, to raise the score through repeated changes.
2. A chat assistant answers well, but its bill is too high.
3. Another assistant also answers well, but users wait too long for replies.
4. A team built the eval ahead of switching to a newer model and has not switched yet.
5. A teammate pulls a committed eval and finds neither `report.html` nor a script that builds it.

**Answers**

1. `/claude-api hillclimb` takes over once the eval and baseline score exist.
2. `/claude-api cost-optimize` reduces spend while quality holds.
3. `/claude-api latency-optimize` reduces response time under the same requirement that quality holds.
4. `/claude-api migrate` applies, because the model move is still ahead.
5. Any `/claude-api` command will do as a first step, since running one extracts `shared/evals/report/build-report-lite.mjs` along with the claude-api skill's guides. The second step is to run the builder with `node` against the flow directory:

```bash
R="<base directory>/shared/evals/report"   # the "Base directory for this skill" shown when the skill loaded
B="$R/build-report.mjs"; [ -f "$B" ] || B="$R/build-report-lite.mjs"
node "$B" .claude/hillclimb/<flow>/
```